A live autocomplete or quick-reply feature depends on short waits, so response speed drives its model decision on the Claude API. The fastest response times, with high intelligence retained, come from Claude Haiku 5.5, requested as `claude-haiku-5-5`. Further tuning of how fast and how expensive its requests are happens mainly through one control, which is effort. Its `low` level is the one that runs quickest and costs least.